**Q: My script calls Claude Code with `--json-schema` and it dies with exit code 1 before answering anything. The error ends in something about "allowed values". What's it telling me?**

The schema you passed failed JSON Schema compilation. In non-interactive mode (a run such as `claude -p`), Claude Code v2.1.205 and later exits with code 1 in that case and never runs the prompt. The output looks like this:

```text
Error: --json-schema is not a valid JSON Schema: data/type must be equal to one of the allowed values
```

Read the part after the second colon. That text is the validator's diagnostic, and it names the keyword or location that failed, here `data/type`. Correct that part of the schema and rerun the command.